Saving a Zoom Mail message as a draft rather than sending it takes only a change of URL in the examples from the partner-built Zoom plugin for Claude. The payload stays identical: the email is written in RFC 2822 format, base64 encoded, and placed in the `raw` field of a JSON object, as in the snippet below. Where a send request goes to a path ending in `/messages/send`, this one is POSTed to the Zoom Mail REST API's drafts endpoint, `https://api.zoom.us/v2/emails/mailboxes/{mailbox}/drafts`.

```javascript
body: JSON.stringify({
  raw: encodedMessage
})
```